Refreshing what a marketplace lists and updating the plugins installed from it are separate things in Claude Code. To refresh all marketplace listings in one go while installed plugins keep the versions they have now, leave the name argument off the shell command and run plain `claude plugin marketplace update`.